When a workshop participant asks where their answers end up, a trainer running AI Fluency for pK-12 Train the Trainer from Claude Academy can tell them that responses stay on the participant's own device. This holds for each person who fills in the learner workbook, the piece of the kit that trainers hand to the people they train.